**Inherited a PHP service that configures Claude Managed Agents built-in tools through one generic config class. It dates from an older SDK. What's the current way?**

Build each entry from the type that belongs to its tool. In Go, Java, C# and PHP, the agent toolset's `configs` is a union with one member per built-in tool, so code written when all tools shared a single config type has to update how it constructs entries. Disabling `web_fetch` in PHP looks like this:

```php
BetaManagedAgentsWebFetchToolConfigParams::with(enabled: false)
```

C# expresses the same entry with an object initializer:

```csharp
new BetaManagedAgentsWebFetchToolConfigParams { Enabled = false }
```

Other tools have their own types, for example `BetaManagedAgentsBashToolConfigParams` for `bash`. Python, TypeScript and Ruby code using simple `name`, `enabled` and `permission_policy` dicts or hashes is unaffected.